**I figured allowlisting a private IP in self-hosted Claude Managed Agents has no downside, since there's no DNS to tamper with. True?**

Not quite: it carries a different risk. Once a private IP address is in `mcp.allowed_hostnames`, the other Model Context Protocol (MCP) servers that you have allowed can redirect requests to that address. Add it only if you trust those other allowed servers, so review the rest of the allowlist first.

Each option in self-hosted Claude Managed Agents therefore has its own condition. Listing a name in `mcp.private_hostnames` requires that you control its DNS records, while listing a private IP address requires trust in your other allowed MCP servers.